**Archiving an MCP tunnel from the shell**

To archive an MCP tunnel from a terminal, set `TUNNEL_ID` to the tunnel's `tnl_...` ID, set `ANTHROPIC_API_KEY`, and send a POST with no body:

```bash
curl https://api.anthropic.com/v1/tunnels/$TUNNEL_ID/archive \
    -X POST \
    -H 'Content-Length: 0' \
    -H 'anthropic-version: 2026-10-21' \
    -H 'anthropic-beta: mcp-tunnels-2026-06-22' \
    -H "Authorization: Bearer $ANTHROPIC_API_KEY"
```

This curl command invokes the Claude API's Archive Tunnel endpoint, and its effect cannot be undone. The `anthropic-beta` line is mandatory for the research-preview Tunnels API, which can change with no deprecation period.